**Runbook: finding and stopping a Message Batch that was submitted by mistake (Python)**

A Message Batch is a group of Claude Messages API requests that Anthropic processes asynchronously at 50% of standard prices. Suppose a scheduled job submitted one with the wrong prompt and nobody wrote down its ID. The Anthropic Python SDK can locate the batch and cancel it.

*Step 1: print every batch.*

```python
import anthropic

client = anthropic.Anthropic()

for batch in client.messages.batches.list(limit=20):
    print(batch.id, batch.processing_status)
```

Although the call passes `limit=20`, this loop does not end with the first page. Iterating whatever a `list()` call returns makes the SDK auto-paginate, so the loop walks through all pages and prints all batches. This holds for any `list()` call in the Python SDK, not only the one for batches.

*Step 2: avoid the `.data` shortcut.* The returned page object has a `data` attribute, and reading it looks equivalent. It is not: `data` holds only the items of the current page. A search limited to `data` can miss a batch that sits on a later page. The same object exposes `last_id`, the cursor, which matters only to code that manages paging itself.

*Step 3: cancel by ID.* With the ID from step 1 stored in `wrong_batch_id`:

```python
cancelled = client.messages.batches.cancel(wrong_batch_id)
print(f"Status: {cancelled.processing_status}")  # "canceling"
```

The `cancel()` method returns a batch object, and its `processing_status` reads `"canceling"`. A script that confirms the cancellation should compare against that exact string. The similar word `"canceled"` belongs elsewhere: it is one of the per-request result types found in `result.result.type` when the batch's results are read.